**Code review: a test script for a freshly uploaded custom skill**

A teammate uploaded a custom skill (organization-specific expertise packaged for the Claude API) and wrote this Python SDK test. The review compares it with the Claude Cookbook custom skills tutorial from October 15, 2025.

```python
response = client.beta.messages.create(
    model="claude-sonnet-5-5",
    max_tokens=4096,
    container={"skills": [{"type": "anthropic", "skill_id": skill_id, "version": "latest"}]},
    messages=[{"role": "user", "content": "Does this work?"}],
)
print(response.content[0].text)
```

*Skill type.* Inside `container.skills`, `"anthropic"` marks Anthropic's pre-built skills, which have short IDs like `"pptx"`. A skill you uploaded takes `"type": "custom"` and the ID returned at upload. `"version": "latest"` is valid for either kind.

*Missing parameters.* The tutorial's skill requests also pass the code execution tool and three beta flags.

*Prompt.* The tutorial tests with realistic sample data. For its Financial Ratio Analyzer, it supplies an income statement, a balance sheet and market data, then asks for ratios and analysis.

*Output.* Reading the first block assumes that it is text. Loop over all blocks and check the type.

```python
response = client.beta.messages.create(
    model="claude-sonnet-5-5",
    max_tokens=4096,
    container={"skills": [{"type": "custom", "skill_id": skill_id, "version": "latest"}]},
    tools=[{"type": "code_execution_20250825", "name": "code_execution"}],
    messages=[{"role": "user", "content": test_prompt}],
    betas=["code-execution-2025-08-25", "files-api-2025-04-14", "skills-2025-10-02"],
)
for content in response.content:
    if content.type == "text":
        print(content.text)
```

*Reruns.* If the script also uploads the skill on every run, the second upload will collide with the first, because custom skill display names must be unique. An error mentioning "already exists" or "cannot reuse" signals the collision. Delete the old skill beforehand or pick a unique `display_name`.